**A stream that ends quietly during a long tool call**

When a Claude Managed Agents event stream closes with no error in the middle of a lengthy tool call, the turn is not necessarily finished. Several minutes with no event is enough for the server to close the stream, and connections can also simply drop. For sessions using async tools, where calls are answered as their events arrive, the remedy is to keep reconnecting for as long as the turn lasts and to recover missed events from the session's history.